**Who can connect an authorization server, and where**

Only an organization Owner, or an admin who holds full Claude Tag management permission, can link Claude to the OAuth 2.0 authorization server their organization runs. Someone with either role opens the admin settings, finds **Claude Tag** in the sidebar, and goes to the **Federated agent access** page. The part of that page to use is named **Authorization servers**.